**Q: Server-side logic around a StoreConnect page request: which skill in the StoreConnect Agent Skills plugin?**

Use `storeconnect-controllers`. This skill in the StoreConnect Agent Skills plugin for Claude is about running server-side logic around a StoreConnect page request, and the mechanism it works with is the Liquid controller template. Its description names these topics, among others:

- The before/after/final phases.
- The registered controller/action key rule.
- Action tags, such as params and variables.

For implementing controllers as part of storefront theme and frontend work, the same plugin includes the `sc-theme-developer` agent, whose scope lists controllers alongside Liquid templates, theme assets, forms, components and styling.